While linking Claude Enterprise to an internal course catalog server, a university developer mistyped the domain during installation. He spotted the typo a day later, after it had been saved, and wonders whether he is stuck with it.

The mistake is fixable. When setup for an MCP tunnel in Claude Enterprise has stored a wrong domain, the stored value can be corrected, and the same holds for a wrong ID. Setup here refers to the work of `setup`, the setup component of the tunnel stack, which is the set of components that he deployed in the university's network.

He should follow the Wrong domain or ID guide, written for correcting the value that setup stored: https://platform.claude.com/docs/en/agents-and-tools/mcp-tunnels/claude-enterprise/correct-a-domain-or-id